No answer, or half an answer, inside an otherwise normal Claude API response is the sign of a refusal. It comes from safety classifiers, the checks that Claude Platform runs over requests as well as responses. The app has to detect this case in its own code. In most cases the user can still get an answer, because a different model can take the request; Claude Platform calls that step fallback.